Before a migration, the developer of a bookkeeping assistant wants a backup script that walks through every packaged capability the team has uploaded for Claude and saves each revision's contents. She expects to need a long list of permissions.

Two are enough. On Claude Platform on AWS, these uploads are skills, and AWS IAM actions under the `aws-external-anthropic` prefix control their routes. `ListSkills` authorizes `GET /v1/skills`. `GetSkill` authorizes four reads:

```text
GET /v1/skills/{id}
GET /v1/skills/{id}/versions
GET /v1/skills/{id}/versions/{version}
GET /v1/skills/{id}/versions/{version}/content
```

Listing versions falls under `GetSkill`, not `ListSkills`. The script has no use for `CreateSkill`, which authorizes `POST /v1/skills`, or for `DeleteSkill`, which authorizes `DELETE /v1/skills/{id}`. CloudTrail classifies all of these actions as Data events, its label for high-volume data-plane operations.